A technical writer is preparing an internal guide for teammates who will chat with workspace agents, some from Claude Code and some from claude.ai. He wants to know whether the final part of the guide must be written twice.

For the Managed Agents MCP server (TypeScript) quickstart in anthropics/claude-quickstarts, one ending covers both groups. The setup paths start differently: Claude Desktop and Claude Code use stdio, while claude.ai needs HTTP, a deploy and a connector. Both paths end with the same tool loop and with relay-mode Project instructions:

```
send_message → wait_for_idle
```

In that loop, Claude calls `send_message` against a Managed Agents session and then `wait_for_idle`, the tool that turns the session's event stream into a request/response result, so the agent's reply returns to the user. The checklists for both paths are in `skill.md`.